**Our HTTP client retries everything on 5xx and dropped connections. Is that okay for the Plugins API?**

Exclude uploads from that blanket policy. After a `500`, a `503`, or a lost response from the Claude Enterprise Plugins API, an upload might already have been stored, so don't resend it blindly.

These requests are safe to repeat: reading, validating a marketplace, changing the served version (the one members get), setting an installation setting, and setting a marketplace default. Deletes and removals of installation settings differ: a repeat returns `404` if the first attempt succeeded.

A `503` is usually a temporary failure. For requests that are safe to repeat, retry with backoff, and cap the attempts at a limit of your own.